**Which key can read a Plugin's versions?**

Reading a Plugin's version list in a Claude Enterprise organization takes a key with one of three scopes. Two belong to Admin API keys: `read:plugins` and `read:org_audit`. The third, `read:compliance_org_data`, belongs to a Compliance Access Key and is not accepted when the Compliance API is not enabled. These are the credentials for List Plugin Versions, the Plugins API endpoint from Anthropic at `GET /v1/organizations/plugins/{plugin_id}/versions`.